`keywords` is an array of strings in a Claude Code plugin's `plugin.json` manifest, holding tags for plugin discovery and categorization. The plugin-dev plugin's manifest reference recommends 5-10 keywords that include functionality categories, technology names and common search terms, and that avoid duplicating the plugin name. It suggests four categories: functionality (such as `testing`), technologies (such as `typescript`), workflows (such as `ci-cd`) and domains (such as `devops`).

```json
{
  "keywords": ["testing", "automation", "ci-cd", "quality-assurance"]
}
```